Contacting upstream maintainers, filing a report and publishing externally are actions reserved for the user, and Claude is instructed to stop if it is about to take any of them. The same holds for coordinated disclosure of a likely vulnerability spotted partway through the work: Claude's part is to flag it at once and handle the details as sensitive. These rules come from stage 2 of the Claude Security plugin's attack-surface-analysis pipeline, called the Early Reachability Audit.